A physical therapist helping to plan a knee-brace trial has settled on pain as the main measure, but he also wants to track walking distance and skin irritation. He is unsure where these extra measures belong.

They fit the Secondary tier of the NIH/FDA clinical protocol template in the anthropics/healthcare clinical-trial-protocol skill. The template defines secondary objectives as goals that will provide further information on the use of the intervention. Secondary endpoints, the measurements tied to those goals, should be clearly specified and may relate to efficacy, safety or both.

The template gives them two possible roles. They may provide supportive information about the intervention's effect on the primary endpoint, or they may demonstrate additional effects on the disease or condition. He enters walking distance and skin irritation in the Secondary row and briefly explains why each was chosen.